A new sales development rep has been told that his team's Claude setup can prepare him for the coming week's customer calls. He does not know what to type to get it started.

He can use ordinary words. The weekly-prep-brief skill in the partner-built Common Room plugin, from the anthropics/knowledge-work-plugins repository, lists its triggers in its description. They are "weekly prep brief", "prepare my week", "what calls do I have this week" and "Monday prep", and the description adds "any weekly planning request". The list is therefore not limited to those four exact phrases, and a differently worded request to plan the week also fits. Once triggered, the skill has Claude generate a briefing for all of his external calls in the next 7 days.